A podcaster who just released a companion app has no idea how many people return after the first day, and no spare hours to write promotional posts. Kostiantyn Vlasenko handled both needs for Respiro, his iOS stress management app, with Claude's help, according to Anthropic's May 1, 2026 profile.

For measurement he used Amplitude, an analytics service. Claude went beyond integrating Amplitude's basic SDK, the kit that connects an app to the service. It set up full user funnels, retention metrics, and tracking of daily and monthly active users. For content, Claude started writing Vlasenko's blog posts and helped him create TikToks. Vlasenko is a project manager who built Respiro with Claude Code, without a team, after starting it for the Built With Opus 4.6 Claude Code Hackathon in February 2026.